The summarization recipe in the Claude Cookbook, at https://platform.claude.com/cookbook/capabilities-summarization-guide, provides a fully implemented, code-based example of using Claude to summarize contracts. It also contains a section on summary indexed documents, the advanced retrieval-augmented generation (RAG) approach in which Claude summarizes each document in a corpus and then ranks those summaries by relevance to a query. That part gives further details on the approach and includes its own code-based example.